`pausing` is the `status.type` in the agent object that a self-hosted Claude Managed Agents server returns for a pause request. A shortened response:

```json
{
  "id": "agent_local_011CYm1BLqPXpQRk5khsSXrs",
  "type": "agent",
  "status": {
    "type": "pausing",
    "paused_reason": {
      "type": "manual",
      "paused_by": { "type": "api_actor", "api_key_id": "server" },
      "paused_at": "2026-11-30T19:47:31.371070Z"
    }
  }
}
```

Next to it, `paused_reason` holds three fields: a `type` of `manual`, the actor in `paused_by`, and a timestamp in `paused_at`. This example was sent with the server API key, which appears as an `api_actor` whose `api_key_id` is `server`.